After indexing a warehouse of car-repair manuals, a developer counted 1,037 helper threads for a single job. He had understood the maximum to be 1,000 and suspected his counter.

The counter may well be right. In Claude Managed Agents, dynamic workflows (beta) let an agent write a workflow, a program that runs many agents, and a workflow run is one execution of it. The 1,000 limit applies to agents the workflow starts over the run's whole life, and it is not a count of threads. The server can run a failed agent again on a new thread, so a run might have more than 1,000 threads.

Hitting the real limit looks different: when the workflow asks for more than 1,000 agents, the server doesn't start another, and the run ends with `thread_limit_error`. He watches for that result and plans larger collections to need fewer agents per run.